Under 40 minutes from a caregiver calling out of a shift to a confirmed replacement is one of the headline numbers in an Anthropic customer case study on home care. A related figure in it puts average issue resolution below 5 minutes, compared with the 20–30 minutes that manual coordination used to take. Both results are reported for Zingage, the Claude-powered platform that automates care coordination for home care agencies.